An error log that goes quiet does not prove that a conversation kept its reasoning. Consider an agent on Claude Fable 5.2 that truncates old turns, which makes its replayed `thinking` blocks fail the Claude API's preserved-thinking check. One opt-in turns the visible 400 failure into an invisible loss: the request no longer fails the check, and the mismatched reasoning is gone. The truncation itself remains unfixed. That opt-in is `drop_block`, labeled a stopgap in the Claude Fable 5.2 migration guide.